The README of an audiobook-blurb generator says, "All processing happens on AWS." A maintainer tidying the file wants to know if the line is accurate, given that the project's workspace on Claude Platform on AWS dates from August 2026.

The creation date matters. Anthropic uses AWS infrastructure to process API requests, run model inference, and store workspace content such as prompts, outputs, files, Skills, and batches. The exception covers workspaces created before September 18, 2026, 00:00 UTC: for those, Anthropic might process requests, store data, and run inference outside AWS. An August 2026 workspace falls under that exception, so the sentence overstates things.

The maintainer should also avoid naming specific underlying services in the README, because subservices might change without notice for older and newer workspaces alike. To pin inference to a geography, each request can set `inference_geo`.